**Q: What will `k12-lesson-plan-creation` ask me for a science lesson, and what does it just assume?**

When key information is missing, the science reference of Anthropic's `k12-lesson-plan-creation` skill tells Claude to ask, in this order of priority:

1. Grade level, if missing.
2. Topic or standard, if missing.
3. Unit position, if it is helpful context.
4. State, if it can't be inferred.

Everything else Claude is told to infer. Three science defaults are applied silently, without a question to the teacher: NGSS (the Next Generation Science Standards) as the framework, a lesson of 45–60 minutes, and universal access design. If a state is detected in the conversation, the default standard framework is updated to match it.